When Claude Opus 5 launched on July 24, 2026, the developer of a museum-guide app moved nearly everything to it. One job stayed on an older model, with a code comment saying that an early-access Claude Platform feature it relies on did not yet work with the new model.

The feature is Dreams, and the comment is out of date. On August 1, 2026, Dreams added support for Claude Opus 5, whose model ID is `claude-opus-5`. The developer can drop the exception and use Claude Opus 5 with Dreams as well.

Dreams was a research preview at that date. It keeps its own list of supported models, which is the place to check before pairing it with any other model.